A site reliability engineer wants his Claude Code plugin to stop risky shell commands before they run. He wonders whether a request worded that way falls within what the plugin-dev toolkit's hook-development skill covers.

It does. The skill's description lists the requests it is meant for: "create a hook", "add a PreToolUse/PostToolUse/Stop hook", "validate tool use", "implement prompt-based hooks", "use ${CLAUDE_PLUGIN_ROOT}", "set up event-driven automation" and "block dangerous commands". His request matches the last one. The skill is also meant to apply when a user mentions a hook event by name. The named events are PreToolUse, PostToolUse, Stop, SubagentStop, SessionStart, SessionEnd, UserPromptSubmit, PreCompact and Notification. A hook is a script that runs in response to one of these Claude Code events, so naming any of them falls within the skill's stated scope.